# Questions and answers on restructuring the StockPilot agent

StockPilot is the inventory agent that participants decompose in Workshop W5 of Code with Claude 2026, running their version on Claude Managed Agents (CMA).

**Which file does a participant change?**
`agents/starter/agent.py`, the CMA config in the working copy. The agent in `agents/before/` is the read-only original, which runs on the raw Messages API with a 402-line prompt. Both `deploy` and `run_session`, the shared CMA helpers, are kept in `agents/cma.py`.

**Where did the 402 lines of prompt go?**
In the workshop's measured decomposition, 15 lines stayed in the system prompt and 400 lines became skills, instructions that the agent loads on demand. They are spread over 5 files in `.claude/skills/`. The workshop's point is that the amount of knowledge held steady: "The difference is *when* they're in context."

**What happened to the subagents?**
A subagent is a separate agent with its own context window and goal. The original hardcoded 3 of them and the measured result hardcodes none, because delegation is now decided at runtime.

**What gets checked, and against which data?**
The 12 tasks, graders and CLI are in `evals/`. The simulated inventory CSVs are in `data/`, and `uv run seed` regenerates them.

**Must Bash commands be gated by the participant?**
The README says no, because it treats the CMA sandbox as the production-grade boundary. For a local-Bash version of the pattern used on F1, the daily low-stock sweep, it points to Programmatic Tool Calling.